**A colleague told me MacOS-MCP exposes eleven tools. Is that number right, and what are they called?**

Your colleague has it right. The Claude marketplace listing for MacOS-MCP, a lightweight MCP server that bridges AI agents with macOS, shows eleven tools. In the listing's order they are App, Shell, Snapshot, Click, Type, Scroll, Move, Shortcut, Wait, Scrape and Notification. The listing gives these names without individual descriptions, but it summarizes the toolset as pre-built tools for application control, mouse and keyboard input, scrolling, shell commands and desktop state capture.